A hospitality company reorganizes, and Marisol, who heads guest services, takes over the reservations team. She already pulls her own reports on how her staff use Claude, but her menu offers only her old department. The organization's Owner assumes he has to remove her and set her up again.

He only needs to edit her scope. In Claude Enterprise, smart reports show how an organization uses Claude, and delegated access lets non-admins run them for assigned groups, departments, or cost centers. An Owner, a Primary Owner, or someone in a custom role with both the **Analytics** and **Identity & Access** permissions goes to **Analytics > Smart reports**, clicks **Manage access**, and changes Marisol's selections.

The new selection replaces her previous scope, so guest services must stay selected if she should keep it. Reports she already ran remain available to her after the change.